**HIPAA and Skills: is the answer different for managing a Skill and for running one?**

*I'm filling in a feature table for Claude Platform, one row per endpoint. For Agent Skills I have two rows and don't know whether they match.*

They match: both rows should read "Not eligible." Agent Skills, which bundle instructions, metadata and optional scripts or templates for Claude, are not HIPAA eligible. That status covers the `/v1/skills` endpoint, and it also covers `/v1/messages` calls that use `skills`. So it makes no difference whether a request works with the Skill itself or asks Claude to use it in a conversation. If your table has a zero data retention (ZDR) column too, the same two rows are not eligible there either.